When a member of a Claude Enterprise organization finds a skill marked **Blocked**, the skill is unusable until someone allows the version. A banner explains why, provided that the scan recorded a reason, which isn't always the case. The **Blocked** mark is how skill and plugin security scanning, the check for signs of misuse in added skills and plugins, displays its **Failed** result.